A retailer's product-copy tool runs on Microsoft Foundry, and editors refine drafts over many turns while Claude builds on its earlier reasoning. The developer reads that Foundry supports this on Claude Fable 5.2 and schedules an upgrade, without checking which hosting the deployment uses.

The hosting decides the answer. Preserved thinking determines which thinking blocks from earlier turns a model can use. On Microsoft Foundry (hosted on Azure), it is available through the Messages API for Claude Opus 5.5, Claude Sonnet 5.6, Claude Sonnet 5.5, and Claude Haiku 5.5 only. Microsoft Foundry (hosted on Anthropic) covers all nine supported models, adding Claude Fable 5.2, Claude Mythos 5.2, Claude Fable 5.1, Claude Mythos 5.1, and Claude Opus 5.6.

With an Azure-hosted deployment, the developer should select from the four. For the feature on Claude Fable 5.2 within Foundry, the Anthropic-hosted option is the one that lists it.